The dropdown in a credit union's plugin-access form offers "everyone" plus department names, and the backend drops the chosen text into the request path. Every submission fails with `400`.

In the Plugins API path `/v1/organizations/plugins/{plugin_id}/installation_settings/{target}`, which controls who can use an organization-owned plugin, `{target}` has two valid forms. One is the literal `organization`, for the organization-wide setting. The other is a group's `rbac_group_` ID, such as `rbac_group_01F3xQqQzXyWvUtSrQpOnMlK`. Anything else returns `400`.

Map "everyone" to `organization`, and fill the rest of the dropdown with IDs from `GET /v1/organizations/rbac_groups`, which needs the `read:rbac_groups` scope. Setting a group that your organization cannot see in that list returns `404`, even when the ID has the right prefix.

These calls take an Enterprise Admin API key. The Plugins API is limited to Claude Enterprise organizations, not Claude Console ones or those with HIPAA readiness enabled.